When response speed drives the choice of Claude model, Claude Haiku 5.5 carries the Fastest label and Claude Sonnet 5.6 the Fast label, with Claude Opus 5.6 and Claude Fable 5.2 sharing Moderate. Anthropic publishes these labels as comparative latency, measured against its current lineup. How long a given call really takes also varies with how long the prompt is, how much output is generated, and the thinking effort applied.